**The `app.ontoolinput` handler**

`app.ontoolinput` is a host-to-widget handler on the `App` class of `@modelcontextprotocol/ext-apps`. It fires with the arguments that Claude passed to the tool. Anthropic's `build-mcp-app` skill, in the `mcp-server-dev` plugin, describes it as useful when an MCP app widget, an interactive UI rendered inline in chat, needs to know what was asked for, for example to highlight the search term. Its documented shape is:

```js
app.ontoolinput = ({ arguments }) => {...}
```